**Q: We already keep a list of approved and banned AI tools. I'm guessing I can hand that over instead of answering every scenario in the ai-governance-legal interview?**

You can, for whatever the list covers. Part 3 of the cold-start interview, "Use case registry and red lines" (4-5 min), in the ai-governance-legal plugin of Anthropic's claude-for-legal repository, begins by asking whether you have an existing AI use case registry, an AI policy, or a list of approved/prohibited AI tools. You can paste the contents, share a file path, or say "no." When you share a document, the skill extracts the positions in it and skips the scenarios it already covers. Saying "no" leads to a walk through the scenarios.